**Q: I teach fourth grade and I've never set up a design system. Am I right that the `k12-lesson-differentiation` skill isn't supposed to ask me to choose one before it makes my worksheets?**

That's correct. The skill, one of those in Anthropic's k12-teacher-skills repository for Claude for Teachers, gives Claude two cases in which to use a design system on the Design canvas, where the printable pages are laid out. The first is when a design system is marked as the default. The second is when the teacher names one. If neither applies, the instruction is simply not to ask about one. Should you later want a particular design system applied, naming it is enough to meet the second case.